Linked cloud accounts connect an organization on Claude Platform to accounts that it holds in a cloud. An admin creates the link in the Verification Portal, and the thing being linked is an AWS account, a Google Cloud project, or an Azure subscription. Two limits apply. A given account can be linked in just one place at any moment, and an organization has a maximum number of accounts that it can link on each cloud.